A pull request titled "make it cheaper" is taking shape for a bike-share customer chat built on the Claude API. It moves a long policy document behind a tool, shortens responses and lowers `effort`, all in one commit. If the pass rate drops afterward, nobody will know which edit caused it.

The `/claude-api cost-optimize` workflow delivers its changes as one diff per lever, a lever being a single way of reducing spend. Here that makes three diffs: one for the document, one for the output shape, one for `effort`. Each effect on cost and quality can then be attributed to exactly one change. With an eval in place, the diffs are tried one at a time and each is kept or reverted. The `effort` diff goes last, since tradeoffs follow the free wins.